An analyst at a property company has to study the portfolio's numbers, build a slide deck for a leadership meeting, and set up a complicated process that runs inside AppFolio. He asks whether one tool in Claude could cover all three jobs.

The listing for AppFolio Realm-X, a connector in the Claude marketplace, names each of them. It says that users can "Go deep with data analysis and create reports and presentations," and that they can "build and trigger complex workflows to run in AppFolio." Going by that description, the analyst could have Claude do the analysis and produce the report or presentation. He could also have Claude build the workflow and trigger it. The workflow itself runs in AppFolio.

He adds the connector with the "Add to Claude" button on its marketplace page, and the listing says his AppFolio user permissions govern the activity.